Three topics stay out of the questions a teacher gets before a social studies lesson is planned: curriculum context, multi-discipline integration and Taking Informed Action. They are excluded because they fall outside the scope of the skill doing the planning. That rule for Claude appears in `references/social_studies.md`, part of the `k12-lesson-plan-creation` skill in the GitHub repository anthropics/k12-teacher-skills.